**If my agent kicks off a big workflow, does it sit blocked until everything finishes? And do I have to host the orchestration somewhere?**

Neither. With dynamic workflows in Claude Managed Agents (beta), the agent itself writes the workflow: a program that runs many agents in phases and combines what they return. The server then carries out that program in the background, and this execution is called a workflow run. While the run goes on, the agent is free to keep working or to end its turn. You can follow the run by its phases and read each of its threads. The feature belongs to the `multiagent_20261001` type, and every agent in a run uses tokens, so set a session budget.